**Q: After `claude -p` finished, Claude Code said it couldn't save. Which disk am I supposed to clean up, and what if it's a quota thing?**

Read the reason in the stderr message, because it decides the fix. With `the disk is full (ENOSPC)`, free up space on the disk that holds your output file or the path shown in the message, for example `/Users/you/.claude`. With `your disk quota is used up (EDQUOT)`, you have two choices: free up space, or ask for a larger quota.

In both cases, do this before your next non-interactive `claude -p` run. If the failed save was the session's transcript, part of that conversation may be missing when you resume the session.